An integration written before anyone on the team had seen a security control attestation may have no branch for `org_security_control_attestation_updated`. If it reads the whole Activity Feed of Anthropic's Compliance API, it receives that type regardless, unless an `activity_types[]` filter leaves it out. The expected behavior is to let the activity continue on to its destination. This applies to an unknown activity `type` and equally to an unknown value in a field such as `status`, and it is the check for unrecognized values.